**We cache each month's per-project totals in our warehouse and never refetch. Could those numbers go stale?**

For some older usage, yes. In the Claude usage and cost analytics API (beta, header `analytics-usage-cost-2026-08-24`), a past month's split by project can be calculated again. This affects usage from before December 15, 2026 (UTC) that had no project when it occurred.

On recalculation, that usage can land in a project for the first time, shift to another project, or go into the rows with no project. Reports by project tag can change along with it: after a move, the usage takes the tag value that its new project had when the usage occurred.

Usage that was assigned to a project when it occurred isn't affected, because it stays in that project.